**Q: Is there a flag I have to set before the Claude API will let the model ask for more than one tool per response? I can't find one.**

You can't find it because nothing needs switching on. Parallel tool use, meaning several tool calls in a single response, is the default in the Claude API. On supported models such as `claude-opus-5-6` and `claude-sonnet-5-6`, Claude may request multiple tools at once.

Such a response has a `stop_reason` of `tool_use`, and the one assistant turn can contain several `tool_use` blocks, each describing a call for your application to run. Note the word "may": a turn can also hold just one block. Write your handler to go through all the `tool_use` blocks in the response content and answer each with its own `tool_result`.